Lab technicians query Claude from a small Python console script. The author wants one tidy loop that prints the answer live and finishes with the answering model and the reason it stopped.

The script uses server-side fallback, a beta (header `server-side-fallback-2026-07-01`) on the Claude API and Claude Models on Google Cloud (Anthropic managed) that retries refused requests on another model. Four `match` cases over the Python SDK's `stream=True` events cover it:

```python
model = None
for event in stream:
    match event.type:
        case "message_start":
            model = event.message.model
        case "content_block_start":
            block = event.content_block
            if block.type == "fallback":
                model = block.to.model
        case "content_block_delta":
            delta = event.delta
            if delta.type == "text_delta":
                print(delta.text, end="", flush=True)
        case "message_delta":
            print(f"\n{model} {event.delta.stop_reason}")
```

The first two cases track the model, the third prints text, and the last reports the outcome. A printed `refusal` means no model answered.